**Experimental MCP extensions: change rules**

Experimental is the Model Context Protocol (MCP) extension stage with no stability promise. Under SEP-3392 (created 2026-09-25), Extension Maintainers MAY merge any change to an Experimental extension, breaking changes included, without notice, deprecation or Core Maintainer review. Core Maintainers can archive the extension, or an entire experimental repository, at any time. Implementers MUST NOT expect two revisions to be compatible, and they SHOULD pin to a tag or commit.